`type: "agent_with_overrides"` marks the overrides form of the `agent` parameter in Claude Managed Agents, which is in beta. A session created with this form runs a partly changed copy of the agent's configuration, and the change lasts for that session only. Agents are versioned resources, and this form exists so that a one-off adjustment doesn't need a new version. Two typical uses are testing a different model and giving one session a tool that the agent doesn't normally have.